Articulate's plugin for Claude follows a sequence of three steps. First, the user describes the training being created, covering four things: the topic, the goals, who it is for, and how in-depth it should be. Next, the user opens the outline that has been created in Articulate and reviews it. After that review comes the last step, generating the full content for the interactive training.